Market researchers at Yusuf's firm have Claude read dozens of web pages daily. He worries that text hidden in a page could end up in Claude's long-term notes and steer later sessions.

Claude Desktop on third-party (3P) screens for this in version 20.12914.0 or later. Before Claude saves a memory note in the Claude tab, a Claude model on the organization's inference provider checks the note for planted instructions, such as ones from a web page. A note that fails isn't saved. Each check sends the whole note to the provider and counts toward the user's token limit.

If the check doesn't finish within 10 seconds or the provider answers with an error, Claude saves the note anyway, unless Yusuf sets the `skillScanningEnabled` configuration key to `true`. The check doesn't cover notes that users type, imported notes, or the memory of Code sessions.